Restricting an Anthropic federation rule by the subject of a token means testing the verified JWT's `sub` claim. A value ending in `*` is treated as a prefix, while any other value, such as the documented example `repo:my-org/my-repo:ref:refs/heads/main`, must equal the claim exactly. The Anthropic Terraform provider takes this value in the `subject_prefix` attribute of the `match` block on `anthropic_federation_rule`. A wildcard-only value like `*` does not satisfy the block's requirement for at least one condition.